**Q: Just saved the Vercel connector in Claude Tag. Quickest way to check it worked?**

Ask Claude what it can reach. Go to a channel where the Vercel connector is on, start a new thread, and send:

```text
@Claude what can you access from this channel?
```

Once the connector is live, Vercel appears in the list that Claude returns. Both conditions are part of the test: the channel must have the connector on, and the thread should be new, because new threads pick up the connector on their own. In a thread that already existed, you would ask Claude to use Vercel by name.